**"A separate verification step will do that": a clause with no prerequisite**

The recommended report-every-issue prompt for Claude Sonnet 5 code review contains this sentence:

```text
Do not filter for importance or confidence at this stage - a separate verification step will do that.
```

The prompt is usable whether or not such a step has been built. Taking confidence filtering, meaning the removal of findings that the model is unsure about, out of the step that finds bugs often helps, but an actual second step is not a requirement.